**Should I write my own router that guesses which tools to send with each request?**

*Our internal assistant wraps CRM, billing, calendar and dozens of other systems. A typical question touches two or three of them, and sending every schema eats context.*

Look at tool search first. It is a server-side tool in the Claude API meant for this situation: a big tool library of which only a few entries matter to any given request. Claude discovers the relevant tools dynamically, so the full set of definitions doesn't have to be loaded into the context window.

Tool search is for discovery, where Claude finds what it needs on its own. When your application must itself decide that the tool set has changed, such as on a mode switch, the fit is mid-conversation tool changes, a separate beta feature.